`--configure-git` determines how commits made from a lifecycle hook (`checkout` or `post-session`) are signed on a Claude Code self-hosted runner, v2.1.280 or later. With the flag, they are signed as the session. Without it, `commit.gpgsign` and `tag.gpgsign` are both `false`. Older runners set none of the lifecycle-hook git settings, and under this flag a commit from a hook failed unless the hook disabled signing:

```bash
git -c commit.gpgsign=false commit -q -m "runner snapshot: $CLAUDE_RUNNER_SESSION_ID"
```

Self-hosted environments are in public beta on Team and Enterprise plans.